**DSA keys and OpenSSH updates for Claude Desktop**

A DSA key (SSH key type `ssh-dss`) can stop working once a server's OpenSSH is updated, because an updated server can refuse DSA keys. This matters when you update OpenSSH to add a key exchange method that Claude Desktop accepts. If a DSA key is how you sign in, add an ECDSA key to that server before the update. Create it with this command and accept the default file name:

```bash
ssh-keygen -t ecdsa -b 384
```

If it asks to overwrite a file, enter `n` and use your existing `id_ecdsa` key. Leave the DSA key in place, including in your SSH agent, which may hold your only copy.